`content-gap-analysis` is one of the skills included in Keyword Research Skills, the Claude marketplace plugin made by Automations.app. The plugin's listing says it finds credible gaps from two inputs: competitor rankings and first-party coverage. It is meant for distinguishing related topics with missing pages from topics worth ignoring.